**`syncClaudeAiSkills` and `syncClaudeAiPlugins` in Claude Code**

`syncClaudeAiSkills` and `syncClaudeAiPlugins` are the opt-out settings for account syncing, which Claude Code 2.1.275 added on September 17, 2026. With that release, skills and plugins enabled on a claude.ai account were synced to terminal sessions signed in with the same account. Setting either key to `false` opts out of that half of the sync:

```
syncClaudeAiSkills: false
syncClaudeAiPlugins: false
```

The first line covers skills, and the second covers plugins.